**Skills in a Claude plugin**

Skills teach Claude to use a product the way it's meant to be used. In a Claude plugin, they are where the developer writes down the sequence of steps, the defaults, and what good output looks like. They belong in the plugin when the developer doesn't want results to depend on how each user happens to prompt. With only an MCP connector, Claude is left to work out the workflow from tool names.